The `claude_code.hook` span appears in Claude Code's OpenTelemetry traces only when detailed beta tracing is active. That requires both `ENABLE_BETA_TRACING_DETAILED=1` and `BETA_TRACING_ENDPOINT`, a pair that also changes where logs and traces go. Set them in the shell, user settings or managed settings; project and local settings ignore both. Interactive CLI sessions additionally require the organization to be allowlisted for the feature, while Agent SDK and non-interactive `-p` sessions don't. Use detailed beta tracing only for debugging, not in production: export volume is high, and its content attributes aren't part of the stable span schema.